**Laying out and starting a staircase walk**

The staircase walk for Claude cost searches uses a simple table:

- Rows hold model tiers, ordered by capability.
- Columns hold effort notches, running from low to high.
- The walk begins at the top-left cell and proceeds monotonically.

Following that path evaluates roughly (tiers + effort notches) cells, whereas a complete sweep needs (tiers × effort notches). The cells left untested are the expensive corner of the table.